A partner company sent Jonas, an integrations specialist, nothing but a web address for their Model Context Protocol (MCP) server. Every example he had tried so far began with a command that starts a server on his own machine, and here he has nothing to start.

The MCP Inspector handles remote servers as well as local ones. In place of a launch command, Jonas points it at the address with `--server-url` and names the transport with `--transport http`:

```bash
npx @modelcontextprotocol/inspector --server-url https://api.example.com/mcp --transport http
```

He replaces the example address with the partner's. Because the command has no mode flag, it starts the Inspector's default Web client, the graphical inspector in the browser. He should still read the server's own README first, since each MCP server has its own required commands and arguments.